The thinking display setting, `Display` on `ThinkingConfigAdaptive` in the Anthropic C# SDK, defaults to omitted on Fable 5/5.1/5.2, Mythos 5/5.1/5.2, Opus 4.7+ and Sonnet 5+. Omitted means that the thinking text in the response is empty. Assigning `Display.Summarized` opts in to summarized thinking text, as this request to Claude Opus 5.6 does.

```csharp
using Anthropic;
using Anthropic.Models.Messages;

AnthropicClient client = new();

var response = await client.Messages.Create(new MessageCreateParams
{
    Model = "claude-opus-5-6",
    MaxTokens = 16000,
    Thinking = new ThinkingConfigAdaptive { Display = Display.Summarized },
    Messages = [new UserMessageParam { Content = "Is 391 a prime number?" }],
});
```